Message thread contents have a fixed upper limit on retention. A message thread is the Claude Messages API beta (header `message-threads-2026-08-12`) that keeps a conversation on the server between turns. The API chooses each thread's expiry, but whichever time it picks, the conversation, system prompt and tools are deleted no more than 1 hour after the thread's last use. While they exist, they stay in memory, are encrypted under a server-managed key, and are never written to durable storage. Even with this handling, message threads are not eligible for zero data retention (ZDR).